**Which plugin folders Claude Code still scans after a manifest change**

If a Claude Code plugin's manifest points to other locations for its components, the default folder may or may not still be scanned, depending on the component. Skills under `skills/` keep loading alongside those in any additional directories. The `commands/` and `agents/` folders stop being scanned once their manifest keys are set. In `.claude-plugin/plugin.json`, the additive key is `skills`, while the two keys that replace the default scan are `commands` and `agents`.